Halfway through a billing period on Claude Pro, Olivia hired two bookkeepers and upgraded her account in place to a Claude Team plan. The next morning her statement showed the Team charge and no money back, so she began hunting for a form to fill in.

No form is needed. When a Pro, Max or Ultra plan bought directly from Anthropic is upgraded in place to Team, the individual subscription is cancelled automatically and a prorated refund covers the unused part of the billing period. The refund is issued about 24 hours after the Team payment goes through, and depending on the bank it can take several more business days to show on a statement. Unused credits that she bought directly from Anthropic are refunded too. Plans bought through Google Play or the Apple App Store follow different processes.